Teachers using a classroom debate-prep tool asked to see which search terms the assistant chose. The developer read `input` from the event that opens the search call and always found `{}`.

In a streamed Messages API response that uses the web search tool, the `server_tool_use` block receives its input afterwards, through `content_block_delta` events whose delta type is `input_json_delta`. Each one carries a `partial_json` string fragment, and the first may be empty. In a Claude Opus 5.6 weather request, pieces such as `{"query`, `":` and ` "weather` add up to `{"query": "weather NYC today"}`. The tool should concatenate them and parse once `content_block_stop` closes the block. In Python, with `events` holding that one block's parsed event data:

```python
import json

buffer = ""
for data in events:
    if data["type"] == "content_block_delta" and data["delta"]["type"] == "input_json_delta":
        buffer += data["delta"]["partial_json"]
    elif data["type"] == "content_block_stop":
        print(json.loads(buffer)["query"])
```